**I put `"amount": "500"` in my Claude Managed Agents budget, so that's five hundred dollars of headroom, correct?**

That is $5, not $500. The `amount` inside a Managed Agents (beta) `budget`, the hard cap on a session's list-priced spend, is counted in minor units, meaning cents. So `"500"` is $5 and `"2500"` is $25.00. For five hundred dollars, write this:

```json
{
  "type": "limit",
  "max_list_cost": { "amount": "50000", "currency": "USD" }
}
```

Note the format as well: the value is an integer string, in quotes and with no decimal point, and `USD` is the only currency. Since your session already has a budget, a session update can change it to the figure you meant.